**Do threads have their own lifecycle events in Claude Managed Agents, or do I reuse the session ones?**

Threads have their own set, and it mirrors the session set one for one in Claude Managed Agents (beta):

| Session | Thread |
| --- | --- |
| `session.status_running` | `session.thread_status_running` |
| `session.status_idle` | `session.thread_status_idle` |
| `session.status_rescheduled` | `session.thread_status_rescheduled` |
| `session.status_terminated` | `session.thread_status_terminated` |

Two behaviors are shared across the columns. Both idle events include a `stop_reason` (`stopReason` in Java and PHP, `StopReason` in C# and Go). Both rescheduled events mean that a transient error occurred and an automatic retry is under way. The thread names keep the `session.` prefix and insert `thread_` before `status`.